Over a year, a help-desk agent for a printer manufacturer has scattered what it knows about paper jams across hundreds of tiny overlapping notes. The developer began merging them by hand and gave up, partly from fear of damaging the only copy.

A dreaming session handles the merge. In Claude Managed Agents, notes that persist across sessions live in a memory store (beta), and a dreaming session consolidates a store's fragmented content into a separate, new output store. The original is not modified, so his existing copy stays as it was.

Two steps remain afterward. First, he switches his sessions over to the output store. Then he archives the original, which makes it read-only and cannot be reversed, or deletes it permanently along with its memories and versions. Condensing this way is best done before a store reaches its 10,000-memory limit.